**Confirming a trusted-device revocation finished**

*One of our admins revoked a member's trusted devices. If the event is in the Claude Compliance API feed, can I take it that the whole thing went through?*

Check the `completed` boolean first. The `org_user_trusted_devices_revoked` activity in `GET /v1/compliance/activities` records an organization admin revoking a member's trusted devices and signing that member out of all active sessions. `completed` tells you whether the operation finished fully. A value of false marks an attempt that revoked the counted credentials but failed before finishing.

The remaining details are `user_id`, the member's tagged ID; `devices_revoked_count`, the number of trusted devices revoked; and `sessions_revoked_count`, the number of active sessions the member was signed out of.